A data engineer has a Python job that writes plain-language notes on nightly sales figures. The job runs under AWS credentials, and the engineer has started hand-writing code to sign HTTP requests so that Claude calls can use them.

The Anthropic Python SDK already has a client for this. Claude Platform on AWS is Anthropic-operated access to Claude through AWS infrastructure, and the `aws` extra installs support for it:

```bash
pip install -U "anthropic[aws]"
```

The class is `AnthropicAWS`. Called with no arguments, it reads the region from `AWS_REGION` and the workspace ID, which routes requests to the engineer's Claude workspace, from `ANTHROPIC_AWS_WORKSPACE_ID`. Neither value has a default.

```python
from anthropic import AnthropicAWS

client = AnthropicAWS()
client.messages.create(
    model="claude-opus-5-6",
    max_tokens=1024,
    messages=[{"role": "user", "content": "Hello"}],
)
```

The model ID is the bare first-party string, with no prefix.